**After adopting the session tool runner in Python, what has to change in the event loop I already had for Claude Managed Agents?**

Make two changes. First, extend the confirmation branch. A typical loop checks `evaluated_permission == "ask"` only on `agent.tool_use` and `agent.mcp_tool_use` events, and it now has to cover `agent.custom_tool_use` as well, because the runner doesn't send confirmations:

```python
if event.type in ("agent.tool_use", "agent.mcp_tool_use", "agent.custom_tool_use") and event.evaluated_permission == "ask":
    ...  # decide, then send the allow or deny confirmation
```

Second, stop executing custom tools in the loop. The session tool runner runs allowed calls and sends their results, so leave that work to it. Your loop uses the async client and keeps the other duties: sending the `user.message`, displaying `agent.message` text, and reconnecting until the turn is over. When nobody is watching the run, deny paused calls.